Up to 2 hours can pass between activation and the moment Anthropic begins logging its personnel's views of your data. That logging needs no separate switch for organizations with Enterprise Frontier Safeguards or with Enterprise Data Controls, a beta on Claude Platform: it activates by itself and can't be disabled. Claude Platform, Claude Platform on AWS and Claude Models on Google Cloud (Anthropic managed) all behave this way, and the logging feature is named Access Transparency.